# Walkthrough: following one hostile path through a Python memory handler

Claude's memory tool, available on every model, is client-side: Claude asks for operations on files under `/memories`, and the application runs them. Suppose this request arrives:

```json
{
  "command": "delete",
  "path": "/memories/%2e%2e%2f%2e%2e%2fsecrets.env"
}
```

The sequence `%2e%2e%2f` is `../` in URL-encoded form, so the decoded path is `/memories/../../secrets.env`, which points outside the memory directory. Every path in every command must be validated against such directory traversal. This Python function layers the recommended safeguards:

```python
from pathlib import Path
from urllib.parse import unquote

STORE = Path("/srv/agent-memory").resolve()

def locate(path: str) -> Path:
    if path != "/memories" and not path.startswith("/memories/"):
        raise ValueError("path must start with /memories")
    decoded = unquote(path)
    if "../" in decoded or "..\\" in decoded:
        raise ValueError("traversal sequence in path")
    target = (STORE / path[len("/memories"):].lstrip("/")).resolve()
    target.relative_to(STORE)  # ValueError if outside STORE
    return target
```

The hostile path passes the first test, since it does start with `/memories`. The second test decodes it, finds `../` and rejects it. For paths that get further, `pathlib.Path.resolve()` produces the canonical form and `relative_to()` confirms that the result is still inside the memory directory. These two are Python's built-in path utilities; handlers in other languages should use their own language's equivalents.

The application then reports the failure to Claude in a `tool_result` block, with `is_error` set to `true` and the message in `content`:

```python
def error_result(tool_use_id: str, message: str) -> dict:
    return {
        "type": "tool_result",
        "tool_use_id": tool_use_id,
        "content": message,
        "is_error": True,
    }
```

The same block carries ordinary failures, such as `"Error: The path /memories/notes.txt does not exist"`. These error-handling patterns resemble those of the text editor tool.